Repeat sessions landed within 4% of each other in cost, three sessions for each of four settings. The conditions were simple: one-word assistant turns (a reply containing a compaction block was returned in full instead), no tools, and a 5,000-token system prompt carrying a cache breakpoint. Automatic caching, the 5-minute cache and adaptive thinking were on, and effort stayed at `medium`, the default for Claude Haiku 5.5. This was the setup of Anthropic's October 21, 2026 Messages API measurement of the compaction trigger, the prompt size at which a conversation is summarized.